Before a museum opens, its audio-guide backend sends Claude Haiku 4.5 a request that asks for no output, aiming to load the long exhibit notes into the cache ahead of the first visitor. The developer then adds the reasoning allowance that visitor requests use, and the trick can't be made to work.

The morning request is cache pre-warming, which sets `max_tokens` to 0. The allowance is `budget_tokens` from extended thinking, the deprecated Messages API setting turned on by `thinking.type: "enabled"`. These two are incompatible: a request whose `max_tokens` is 0 can't carry a thinking budget. A budget has to be 1,024 tokens or more and also below `max_tokens`, and no number meets both conditions against 0.

While the guide relies on extended thinking, the developer should plan without cache pre-warming.